**Q: Asking Claude to list my teams gives a permission error. I disconnected and reconnected the Microsoft 365 connector, which I thought refreshes permissions, but nothing changed. Why?**

Reconnecting can't fix this. After your tenant (your organization in Microsoft Entra) has approved the connector, Microsoft doesn't show a consent screen again, so a fresh connection never picks up a new permission. When Anthropic adds a permission to the Microsoft 365 connector, whatever feature relies on it keeps failing with a permission error until the tenant approves that permission. Listing your teams is one example: it fails until `Team.ReadBasic.All` is approved. An Owner on a Team or Enterprise plan can run **Test permissions** in Claude, or a Global Administrator can grant consent in Microsoft Entra.